Signing commits with an SSH key file requires Git to read the private key, and under Claude Code's Bash sandboxing those commits fail until the file is opened. Listing the private key file in `sandbox.filesystem.allowRead` makes signing possible, at the price of exposing the key to every command that runs in the sandbox. The failure this addresses is reported as `No private key found`.